**`structuredContentOmitted` on MCP tool results**

`structuredContentOmitted: true` is a flag in the `tool_use_result` of an MCP (Model Context Protocol) tool in the Claude Agent SDK for TypeScript. Version 0.3.287 began setting it when a tool's `structuredContent` exceeded 1,048,576 JSON characters, in which case that content was left off. SDK-server tools and MCP Apps tools were excepted from the cap. Version 0.3.295 later gave MCP Apps tools a separate limit of 8,388,608 JSON characters, and a `_meta.ui` with no `ui://` resource stopped lifting the ordinary caps.

```ts
structuredContentOmitted: true
```